**For a runbook I wrote "Claude calls time out at 10 minutes" as the single default for the Anthropic Python SDK. Is that accurate for everything we send?**

It covers only half of the picture, because the SDK has two default limits. The 10-minute figure is the timeout for non-streaming requests. Streaming requests have their own rule: once a stream has started, it fails after 5 minutes with no data.

A runbook entry could read like this:

| Request type | Default limit |
| --- | --- |
| Non-streaming | Times out after 10 minutes |
| Stream that has started | Fails after 5 minutes without data |

The second limit concerns silence on the stream, so the person on call should look at how long the stream went without data. Both defaults can be changed with the `timeout` option.